**What do I need installed before I try building an MCP client in Rust?**

For the Rust track of the Model Context Protocol (MCP) "Build an MCP client" tutorial, docs version 2026-07-28, you need three things. The first is a Rust toolchain: Rust and Cargo at version 1.88 or newer. The second is an Anthropic API key, since the finished client is a chatbot that sends your queries to Claude. The third is an MCP server for the client to connect to. That server does not have to be written in Rust; a Python server, a Node.js server, or an executable MCP server all qualify. If your toolchain is older than 1.88, update it before creating the project.